# Working the numbers: expiry arithmetic for one Linked billing refresh

Under Linked billing (Claude Platform OAuth, a Beta Service), a back end refreshes a customer's OAuth tokens and passes the new access token to an agent's sandbox. The figures below are made up for the arithmetic. Real lifetimes come from the refresh response.

**Given.** The refresh is sent at Unix time 1,000,000, and the response arrives at 1,000,003. It reports `expires_in` as 3,000 and `refresh_token_expires_in` as 90,000.

**Step 1, stored expiries.** Both counts begin at the send time, so the three seconds in transit aren't added.

- Access token: 1,000,000 + 3,000 = 1,003,000.
- Refresh token: 1,000,000 + 90,000 = 1,090,000.

**Step 2, the cutoff for writing.** The back end sends the token over a channel that the developer built, and sandbox code running as the agent's user writes it to the credentials file. The written token needs more than 30 seconds of life left, so this one must be written before 1,002,970.

**Step 3, the token it replaced.** Within a few minutes of the refresh, Claude API requests that carry the earlier token receive a `401`. A client can respond by reading the credentials file again and sending the request with the new token. With the TypeScript or C# SDK alone, that request fails. The app sends it one more time, and the next request uses the new token.

**Step 4, the scheduled reread.** The Anthropic SDK also reads the file again as `expires_at` approaches. For this token, the 2-minute window opens at 1,002,880. In Java the window is 30 seconds and opens at 1,002,970.